**Splice on the Claude Marketplace**

Splice has a listing on the Claude marketplace, where an "Add to Claude" link lets a user add it to Claude. The listing summarizes its purpose in one line: "Search Splice's sounds catalog, build stacks & more!" The two activities named there, searching and stack building, correspond to the two tools that the listing describes in prose.

The component that supplies the tools is called the Splice MCP Server. According to the listing, the server gives music creators access to discovery and ideation tools that draw on Splice's extensive catalog of royalty-free samples.

Searching is handled by the Describe a Sound tool, which is labeled Beta. It accepts natural language, so a music creator can put the wanted sound into ordinary words and search the sample catalog for the right match.

Stack building is handled by the Create tool. A stack, in this usage, is a set of complementary sounds, and Create assembles such stacks. Splice's listing says that these stacks can inspire a creator's next project.

The two tools therefore differ in what they deliver. Describe a Sound, still in Beta, is aimed at finding just the right sound from a description, while Create produces a group of sounds that complement one another. Both are part of the Splice MCP Server's toolset for working with the royalty-free sample catalog.